**Missing text and surprise errors while continuing a reply**

Kwame writes a recipe assistant that continues truncated replies automatically. In testing he meets two problems. One call threw an error even though its first request had succeeded. Another returned normally, but the half-written recipe was nowhere in `content`.

Both outcomes are defined behavior of `betaAutoResumeMiddleware`, the beta middleware in the Anthropic TypeScript SDK that resumes turns that stop early.

The first case is a failed follow-up. If a request that resumes the turn fails, the call throws that request's error, so Kwame's error handling has to cover the whole call.

The second case is a turn that cannot be resumed, for example because `max_tokens` is too small. A content block that was cut off then appears in the message's `incomplete_content`, not in `content`. Kwame should look in `incomplete_content` for the partial recipe and reconsider the size of his `max_tokens`.